**Can we stop Claude from reading files our company has labeled in Microsoft Purview? Who sets that up?**

Yes, through sensitivity label blocking, a setting for Claude's Microsoft 365 connector. It's available on Enterprise plans, with some exceptions. A Claude Owner or Primary Owner does the setup in Claude under **Organization settings > Data and privacy**. There they connect your organization's Microsoft Entra tenant, which is your organization as Microsoft Entra sees it, and choose the Microsoft Purview sensitivity labels that the connector should refuse. The block isn't absolute: if Microsoft reports no label for a labeled file, Claude can still read that file. The help center article "Block files and email from Claude by sensitivity label" lists the settings to check and what blocking doesn't cover.